**I inherited a project that calls Claude Instant, and a teammate suggested moving it to Claude 2.1. Good plan?**

You do need to move, but Claude 2.1 is a poor target. Anthropic retired the Claude 1 and Claude Instant models on November 6, 2024, so the model that your project names has already been retired from the Claude API.

Claude 2.1 was itself marked for phase-out not long after. On January 21, 2025, Anthropic announced the deprecation of three models: Claude 2, Claude 2.1 and Claude Sonnet 3. Avoid all three as replacements. To see what you can choose from, query the available models with the Models API and pick one that isn't deprecated.